The International Rescue Committee's Claude-built dashboard widened the evidence behind strategic planning for the pilot health team, which came to be informed by all core indicators. Teams had previously worked from two or three. Kristy Crabtree, global lead of technology for programs, said: "We saw really quickly, even in their first data review meeting, how health care workers went pretty immediately into, 'how can we think about this strategically'."